The hint generator of a crossword app does four things: it asks Claude for a clue, checks how long a prompt is beforehand, fills a dropdown with the available models, and shows details for the selected one. Its developer wants an AWS policy that permits these calls and nothing more. On Claude Platform on AWS, where each API route is authorized by an IAM action under the `aws-external-anthropic` prefix, four actions cover the job:

| Task | Route | IAM action |
| --- | --- | --- |
| Ask for a clue | `POST /v1/messages` | `CreateInference` |
| Measure the prompt | `POST /v1/messages/count_tokens` | `CountTokens` |
| Fill the dropdown | `GET /v1/models` | `ListModels` |
| Show one model | `GET /v1/models/{id}` | `GetModel` |

Token counting has its own action, so it appears in the policy next to `CreateInference`.